A real estate agency with forty agents keeps its listing style guide in a shared document. Priya, who owns the agency's Claude Team organization, has been emailing reminders asking everyone to paste the guide into Claude before drafting a listing. About half of the agents remember.

Provisioned skills replace the reminders. A skill gives Claude specialized knowledge and workflows, and owners of Team and Enterprise organizations can upload skills to provision them organization-wide for all users. Priya turns the style guide into a skill and provisions it. It then appears in each agent's individual Skills list, marked with a team indicator.

Members still decide whether to use it. Each agent can toggle a provisioned skill on or off according to their own preference, so an agent who never writes listings can switch it off.